Two separate functions build the requests in a drone survey firm's flight-day assistant. The first describes the weather lookup to Claude. The second, written later by a colleague, sends only the updated conversation on the theory that Claude has already seen the function once. In a Claude Messages API tool loop, the follow-up request repeats everything from the first request and then adds to it. The `tools` array, which defines the functions Claude may call, goes out again with the same `model` and `max_tokens`:

```json
"model": "claude-opus-5-6",
"max_tokens": 4096,
"tools": [
  {
    "name": "get_weather",
    "description": "Get the weather forecast for a city.",
    "input_schema": {
      "type": "object",
      "properties": { "city": { "type": "string" } },
      "required": ["city"]
    }
  }
]
```

Only `messages` changes: it gains an `assistant` message with the first response's `content` and a `user` message with the tool's result. One builder that copies the first request and appends those two messages covers both cases.